Zero data retention (ZDR) is not available for dreams in Claude Managed Agents, apart from one exception: self-hosted Managed Agents under Legacy ZDR. Dreams are research preview jobs that read a memory store and past session transcripts to produce a curated memory store. Sessions are stateful resources, which means their transcripts persist until you delete them. Even the session that runs a dream's pipeline is archived, not deleted, when the dream reaches a terminal state.